The maker of an email-triage agent learns that it can open only links it has already seen, and proposes dropping the list of permitted sites as redundant. The list should stay.

In Claude Managed Agents (beta), `web_fetch` opens only URLs that appeared in the session through an accepted source. That rule reduces the chance that injected text builds a URL carrying private data, but it does not close every route. End-user text, search results, fetched pages and custom tool results can all still add URLs. An email relayed as user message text could bring in any link, and a fetched URL can carry data to the site it points to. Keep `allowed_domains` on `web_fetch` set to the sites the agent needs.

A team porting code from the Messages API should also note that its URL validation rule is similar but uses a different list of sources.